For detail on calling Model Context Protocol (MCP) tools from a Claude Code plugin's commands and agents, the file to consult is `references/tool-usage.md`. Questions about OAuth and authentication patterns go to `references/authentication.md`, and an in-depth look at each server type is in `references/server-types.md`. All three are reference files that come with the mcp-integration skill of the plugin-dev plugin in anthropics/claude-plugins-official.